The `anthropic_beta_vault_credential` resource of the Anthropic Terraform provider supports import of an existing vault credential through the `terraform import` command. Its import ID has two parts joined by a slash: the vault ID comes first, followed by the credential ID.

```shell
terraform import anthropic_beta_vault_credential.example_beta_vault_credential '<vault_id>/<credential_id>'
```